A comic-book shop's owner runs a weekend-long shell loop that asks Claude to describe thousands of back issues. Before starting, she saved one Okta token to disk, and she is wondering whether she must restart the loop whenever a newer token is needed.

The file can be updated in place. With Workload Identity Federation (WIF), an Okta token is exchanged for a short-lived Claude API access token, and the `ant` CLI takes the Okta token from the file named by `ANTHROPIC_IDENTITY_TOKEN_FILE`. It rereads that file on each exchange, so whatever token the file holds at that moment is the one presented. For long-running shells, the file should be refreshed on a timer. The owner can schedule a job that requests a new token from Okta's `/v1/token` endpoint and overwrites the file while the `ant` loop continues.